The bulk run for a crossword app is over: Claude has drafted clues for several thousand words. The Java developer holds an ID and a finished status but no clues, and is searching the status object for them.

With the Message Batches API, answers come from a separate call. Once the batch has ended, the Java SDK's `resultsStreaming(batch.id())` returns a `StreamResponse<MessageBatchIndividualResponse>`, where each `MessageBatchIndividualResponse` is the outcome of one request. Open it in try-with-resources and walk its `stream()`:

```java
try (StreamResponse<MessageBatchIndividualResponse> results =
        client.messages().batches().resultsStreaming(batch.id())) {
    results.stream().forEach(response -> {
        String id = response.customId();
        response.result().succeeded().ifPresent(ok ->
            System.out.println(id + ": clue ready"));
    });
}
```

Results show up in any order, so `customId()` ties each clue to its word. They remain available for 29 days after the batch was created.